`speed: "fast"` turns on fast mode in a Managed Agents (beta) model config, and it works on two models. Claude Opus 5.5 supports it on the Claude API and on Claude Models on Google Cloud (Anthropic managed). Claude Opus 5 supports it on the Claude API only. These conditions describe Managed Agents specifically, not Messages API requests.

```
{id: "claude-opus-5-5", speed: "fast"}
```